A university lab benchmarks Claude models on physics problems of mixed difficulty and wants every contender to set its own reasoning depth. The harness calls the Claude API, with some runs as single requests and others as agent sessions.

Adaptive thinking fits, because Claude determines for each request whether to think and for how long, with no token budget to tune. On the Claude API it is available through both the Messages API and Managed Agents on the same models:

- Claude Fable 5.2, 5.1 and 5
- Claude Mythos 5.2, 5.1, 5 and Claude Mythos Preview
- Claude Opus 5.6, 5.5, 5, 4.8, 4.7 and 4.6
- Claude Sonnet 5.6, 5.5, 5 and 4.6
- Claude Haiku 5.5

For Messages API runs, sending `thinking` as `{"type": "adaptive"}` covers models that think only when asked. In Managed Agents it is always on.